# Review: the header of a draft MCP SEP

The review below checks an invented proposal against SEP-1850, the Model Context Protocol process proposal created on 2025-11-20 and now a Final, historical record. A SEP is a markdown proposal in the `seps/` directory of the specification repository. Names and the number 9999 are made up.

```markdown
# Better Widgets

- **Status**: Ready
- **Type**: Feature
- **Created**: 2 March
- **Author(s)**: Ada
- **Sponsor**: Sam
```

**Title line.** The required form is `# SEP-{NUMBER}: {Title}`.

**Status.** "Ready" is not a permitted value. The choices are Draft, In-Review, Accepted, Rejected, Withdrawn, Final, Superseded and Dormant. The author also changed this field personally, although only sponsors should touch the status or the PR labels. Ada should ask Sam, the maintainer sponsoring the SEP, to restore `Draft` or move it to `In-Review`.

**Type.** Three types exist: Standards Track, Informational and Process.

**Created and Author(s).** Dates use YYYY-MM-DD, and authors appear as `Name <email> (@github-username)`.

**Sponsor.** This field takes a GitHub handle. An author still seeking a sponsor writes "None".

**PR.** The sixth field is missing. It links to the pull request in the form `https://github.com/modelcontextprotocol/specification/pull/{NUMBER}`.

After the author's edits and the sponsor's status correction, the header reads:

```markdown
# SEP-9999: Better Widgets

- **Status**: Draft
- **Type**: Standards Track
- **Created**: 2026-03-02
- **Author(s)**: Ada Example <ada@example.com> (@ada-example)
- **Sponsor**: @sam-example
- **PR**: https://github.com/modelcontextprotocol/specification/pull/9999
```